A scrum master writing instructions for a backlog helper knows what results he wants but has not decided the sequence of work. He wonders whether sizing should come before ranking, and what the ranking should be based on.

An answer appears in the example `ticket-analyzer` agent, part of the `engineering-workflow` template in the create-cowork-plugin skill of Anthropic's knowledge-work-plugins repository. Under the heading "Analysis Process", its prompt tells Claude to follow five steps:

```markdown
1. Read all ticket descriptions
2. Categorize each by type
3. Estimate effort based on scope
4. Map dependencies
5. Rank by impact-to-effort ratio
```

Reading every ticket description comes first. Each ticket is then given a type, and effort is estimated from its scope. Dependencies are mapped fourth. Ranking is the final step, and the criterion is the ratio of impact to effort, which relies on the effort estimate from step three.